Plan mode lets users ask Claude to plan first, and Claude starts once they approve its plan. Claude Desktop v20.24353.0, released on 2027-01-05, added plan mode to chats and to tasks for third-party (3P) deployments. The user's approval of the plan is the point at which Claude begins the work.